**The values changed, but the cluster didn't**

A ceramic tile manufacturer deploys everything with Kustomize, including its Claude Enterprise MCP tunnel. A developer edits `values.yaml`, deploys as usual, and sees the old setting still in effect, because the manifest being deployed was generated before the edit.

For a `kubectl apply` or Kustomize install, the Helm chart has to be rendered again. From the directory that holds `values.yaml`, use the chart version and digest that you verified:

```bash
helm template mcp-tunnel \
  oci://us-docker.pkg.dev/anthropic-public-registry/charts/tunnel:<chart-version>@<chart-digest> \
  -n mcp-tunnel \
  -f values.yaml > rendered.yaml
```

Deploy the output with Kustomize or with `kubectl apply -f rendered.yaml`, and watch the rollout:

```bash
kubectl -n mcp-tunnel rollout status deployment/mcp-tunnel
kubectl -n mcp-tunnel get pods -l app.kubernetes.io/component=gateway
```

Replace `mcp-tunnel` throughout if the install has another name.